An engineering manager, Hana, wants Ankra's AI available where her developers already talk and commit. Half of them chat in Microsoft Teams, the code lives in GitLab and Bitbucket, and she wants automated review with different rules for the mobile and billing repositories.

The relevant part of the Ankra plugin for Claude is the `ankra-ai-gateway` skill. It configures Ankra's AI Gateway across five services: Slack, Microsoft Teams, GitHub, GitLab and Bitbucket. All three of Hana's tools are on that list.

Two settings within the skill's scope matter to her. The safety modes, named Ask and Agent, are set per connection, so the Teams connection and the GitLab connection each have their own mode. The skill also covers the AI code review on every pull request, with per-repository rules, which lets the mobile and billing repositories have separate rules.